A test-writing agent for a payments library misses too many edge cases, and its author is about to spend a sprint wiring in a second, smarter Claude model for it to consult.

That design is the advisor pattern, in which a cheaper executor model runs the loop and asks a frontier model about hard decisions. Benchmark before building it. On Anthropic's coding benchmark, the flagship pairing landed about on the executor model's own effort curve, the line of score against cost as effort rises. The advisor bought roughly what more effort did.

Two simpler measurements on the Claude API come first. Sweep effort on the executor, running the eval at several levels. Then price the stronger model alone in cost per completed task. Those results give the baseline that an advisor pairing has to beat to justify the architecture change.